**Help desk queue: four tickets from a Claude Enterprise organization with CMEK**

Each ticket comes from an organization whose Claude Enterprise data is encrypted with a customer-managed encryption key (CMEK).

**Ticket 1: "An owner enabled Claude Code on the web, but I can't open a session."**
Under CMEK, members can't start new web sessions, whatever the owner sets. The Claude Code CLI is covered by the organization's key, message content included. Claude Code Desktop is off by default, and an owner can enable it for local sessions at claude.ai/admin-settings/claude-code, the Claude Code page under **Organization settings**.

**Ticket 2: "Claude never commented on my pull request."**
Code Review doesn't run on pull requests in a CMEK organization. Two related features are also unavailable: Claude Security (beta) is off regardless of settings, and skill and plugin security scanning can't be switched on, so skills and plugins install without a scan.

**Ticket 3: "Claude turns me down in Slack, and the thumbs buttons don't work in chat."**
Claude in Slack declines requests even after an admin turns it on. Thumbs-up and thumbs-down ratings are off. So are Claude smart reports and the beta Claude Code contribution metrics from GitHub, whatever the organization's settings.

**Ticket 4: "Can Claude operate my laptop from a web chat?"**
It can't. Computer access lets Claude use a member's computer in web or mobile chats and in cloud runs of scheduled tasks, and CMEK prevents enabling it. That setting doesn't govern Claude Desktop chats on the same computer. For browser work there is Claude in Chrome, which the key encrypts; its setting is at claude.ai/admin-settings/browser-extension, also under **Organization settings**.